A backend developer changed which tools Anthropic's computer use demo sends to the API. The conversation on screen looks right, but he wants to confirm what was really in the requests.

The `drive.py` script from the demo's `verify` skill, in the claude-quickstarts repository, leaves several files in its output directory, here `out/`:

- `out/chat.txt` holds the rendered conversation, including `Tool Use: <name>` lines and any error box with its traceback.
- `out/exchange-NN.txt` is one file per API round trip.
- `out/02-chat.png` and `out/04-http-logs-expanded.png` are full-page screenshots.

The exchange files answer his question. The skill says to check `tools`, `anthropic-beta` and the `tool_use` / `tool_result` blocks there rather than trusting the chat rendering. Those files contain the request headers, the request JSON and the response JSON, with auth headers redacted.